Yusuf is writing a small internal tool for a media company's operations team, with a button that retires a trusted identity provider. He wants to know which inputs his form must collect before it calls the Claude API.

The form needs one value. The Archive Federation Issuer endpoint has a single path parameter, `federation_issuer_id`, a string holding the ID of the federation issuer to archive. A federation issuer is a registered external OIDC identity provider. The endpoint also accepts an `anthropic-version` header, which is an optional string.

```
POST /v1/organizations/federation_issuers/fdis_01SDCCSbTxrXDpWc1phhtcfK/archive
anthropic-version: 2026-10-21
```

Here `fdis_01SDCCSbTxrXDpWc1phhtcfK` fills the path parameter. Yusuf's tool must also authenticate with an OAuth access token that has the `org:admin` scope, as Admin API keys are not accepted.